Having read a short quick start, Giovanni still cannot picture a whole app. He runs the tech for a small marketing agency, a client wants a company background with arranged participants in its Zoom meetings, and he learns best from an existing project.

The Immersive Experiences guide in the Zoom plugin for Claude, in Anthropic's `knowledge-work-plugins` repository, points to a sample app for custom layouts at https://github.com/zoom/zoomapps-customlayout-js. The guide is about the Zoom Layers API, which replaces the standard gallery view with a custom video layout, and its own quick start stops at a comment about positioning participants with `drawParticipant()`.

The sample app appears in the guide's list of detailed guides, next to a Layers Immersive Example with complete podcast layout code, a Layers API Reference covering all drawing methods, and a Camera Mode Example for virtual camera overlays. Giovanni opens the sample's GitHub address.